**Lab exercise: first Java request to Claude on Bedrock, with logging turned on**

In this exercise you send one message to Claude Opus 4.6 on Amazon Bedrock's `bedrock-runtime` endpoint from Anthropic's Java SDK. You authenticate with a bearer token, which Bedrock accepts in place of AWS credentials.

**Before you start.** Models numbered 4.6 or lower don't support API version `2026-10-21` on Bedrock, and the latest SDK sends that version by default, so requests can return a 400 error. Use the last major SDK version before that API version and pin it.

**Step 1.** Set `AWS_BEARER_TOKEN_BEDROCK` to your token. The Java SDK treats Bedrock as a backend plugged into the client builder, and `BedrockBackend.fromEnv()` reads the variable:

```java
import com.anthropic.bedrock.backends.BedrockBackend;
import com.anthropic.client.AnthropicClient;
import com.anthropic.client.okhttp.AnthropicOkHttpClient;
import com.anthropic.models.messages.MessageCreateParams;

void main() {
    AnthropicClient client = AnthropicOkHttpClient.builder()
        .backend(BedrockBackend.fromEnv())
        .build();

    MessageCreateParams params = MessageCreateParams.builder()
        .model("us.anthropic.claude-opus-4-6-v1")
        .maxTokens(1024)
        .addUserMessage("Hello!")
        .build();

    client.messages().create(params).content().stream()
        .flatMap(block -> block.text().stream())
        .forEach(textBlock -> IO.println(textBlock.text()));
}
```

**Step 2.** Change the program so that it supplies the token in code. Import `software.amazon.awssdk.regions.Region`, which comes from the AWS SDK, and replace the backend:

```java
.backend(BedrockBackend.builder()
    .apiKey("your-bearer-token")
    .region(Region.US_WEST_2)
    .build())
```

The token goes into `apiKey`, and this form names the region next to it.

**Step 3.** Enable Bedrock's invocation logging service, which can record the prompts and completions from your usage, and send the message again. Anthropic recommends keeping activity logs on at least a 30-day rolling basis so that you can understand your activity and investigate potential misuse. Switching the service on gives neither AWS nor Anthropic access to your content.